The same grading checklist is pasted into four Python scripts at a veterinary-clinic scheduling vendor, and the copies have drifted apart. Each script starts an agent that reworks a staffing roster until it meets the checklist.

These scripts use outcomes in Claude Managed Agents (beta), where the checklist is called a rubric. Uploading it once through the Files API gives every session the same copy. With the Python SDK, write the markdown to disk and upload it:

```python
from pathlib import Path
from anthropic import Anthropic

client = Anthropic()

RUBRIC = """# Roster Rubric
- Every shift lists a named vet
"""
Path("/tmp/rubric.md").write_text(RUBRIC)

rubric = client.files.upload(file=Path("/tmp/rubric.md"))
print(f"Uploaded rubric: {rubric.id}")
```

The value of `rubric.id` becomes the `file_id` in each `user.define_outcome` event, as `"rubric": {"type": "file", "file_id": rubric.id}`.